**Who should write the summary if recent thinking must survive?**

Recent turns keep their thinking after a trim when the Claude API writes the summary, provided the request meets the feature's conditions for kept thinking. This matters on preserved thinking models like `claude-sonnet-5-5` or `claude-fable-5-1`, where thinking is checked against the history that came before it. The application then does two things: it drops the summarized messages, and it opens `messages` with the block that came back. The feature that produces this block is on-demand compaction.